**What should I have figured out before I write a single line of a Claude skill?**

The quick checklist in Anthropic's Complete Guide to Building Skills for Claude has a "Before you start" stage with four items. You should have identified 2-3 concrete use cases. You should know which tools the skill needs, whether those are built-in tools or MCP tools. You should have reviewed the guide itself along with example skills. Finally, the folder structure should be planned. If you want to move faster, the guide suggests having the skill-creator skill, which can generate skills from descriptions, produce your first draft, and then going through the checklist to make sure nothing was missed.